An engineering manager at a logistics startup let her team ask Claude for bug fixes from pull request comments, and now she needs to know which budget lines those requests draw from. The Claude Code GitHub Action, which runs Claude Code inside a repository's workflows, consumes two kinds of resources on every run.

The first is GitHub Actions minutes. The action runs on GitHub-hosted runners, so each job counts against the team's minutes under GitHub's billing. The second is API tokens, and the amount varies with the length of prompts and responses, the complexity of the task, and the size of the codebase.

How the workflow authenticates decides where the model usage lands. If it uses an OAuth token, runs use the Claude subscription instead of API billing, and the GitHub Actions minutes are still consumed.